**Preventing organizations from adding or replacing connectors**

A tenant administrator in Claude for Government may want organizations and groups to be unable to add their own connectors (links between Claude and Model Context Protocol servers) or to swap out the ones the tenant supplies. The control for this comes at the start of adding a connector on the tenant Config page, before the server details. There the administrator picks between two options for organizations, and the one that imposes the restriction is **Must use this value**; the alternative is **May set their own value**.